Two developers on a fitness app compare notes. Noor gets a prompt whenever Claude builds and launches the app on the simulated iPhone, and Felix says he has not been seeing those prompts. They suspect one installation is broken.

Neither is. They use the iOS Simulator in Code, the coding surface of Claude Desktop on 3P (third-party), which an administrator turns on with `iosSimulatorEnabled` on macOS 15 or later with Xcode. Builds and launches ask for permission, but the mode matters. In Auto mode a safety check decides, and Auto mode is the default unless the managed key `autoModeEnabled` is `false`. Bypass mode never asks. Taps and typing in the simulator do not ask either, once they have been allowed.

The two should compare the mode each session runs in, and ask their administrator whether `autoModeEnabled` is `false` on Noor's Mac.